Fatima expected her test log to point at a proxy or a variable, but it gave a reason that matches nothing she configured. She runs cloud sessions for an e-commerce team on runners in a Claude Code self-hosted environment, which is in public beta on Team and Enterprise plans.

The line she searched for, `auto mode server check`, reports whether auto mode's server-side classifier review reached the session; it needs Claude Code v2.1.341 or later on runner and session. Hers ends `off reason=rules_too_large`. For that reason, for `anthropic` and `set_by_server`, and for any reason other than `network_or_provider`, `variable_off` and `betas_off`, the procedure is to test again later. If the reason repeats, she reports an issue with the session's ID. One exception applies: a Claude Tag session showing `anthropic` or `set_by_server`, where Anthropic hasn't turned the review on, needs no change to the setup.